A hands-on software engineer who has strong fundamentals, has already built with large language models (LLMs), and has helped other people adopt AI matches the profile Anthropic describes for its first Claude Frontier Academy program. Organizations nominate such engineers to deepen their skills with Claude. The program designed for this profile is the Frontier Deployed Engineer Residency.